**`initial_events` in a Managed Agents deployment**

`initial_events` is an array on a Claude Managed Agents deployment (beta), the configured agent instance that binds an agent to an environment, credentials, initial events and an optional schedule. In the example response of the Claude API's Get Deployment endpoint, the array holds one event of type `user.message`, whose `content` is a list with a single text block:

```json
"initial_events": [
  {
    "content": [
      {
        "text": "Compile yesterday's orders into report.md.",
        "type": "text"
      }
    ],
    "type": "user.message"
  }
]
```